**Q: Someone told me I can change my playbook just by telling Claude in plain words, without editing a config file. True for the claude-for-legal plugins?**

True, according to the closing note of the cold-start-interview skill in the legal-builder-hub plugin, part of Anthropic's GitHub repository anthropics/claude-for-legal. The note says you can always say something like "update my playbook to prefer X" or "change my escalation threshold to Y", and the relevant skill will write the change. It also says that the practice profile, the configuration written during setup, gets better as you use the plugins. When a skill's output feels off, the note says that is usually a position to tune, and that the output will tell you which one.